"We can't allow inbound traffic from Anthropic's IP addresses" is a statement that doesn't end a plan to give Claude access to an internal Model Context Protocol (MCP) server. It is one of the conditions that calls for a connection started from inside the network, with the firewall's inbound rules left as they are. Anthropic's feature for this is MCP tunnels, which Claude Enterprise makes available and Claude Platform has in research preview.